A twenty-minute timer is the only thing restraining a literature-review agent at a small biology lab. The timer says little about money, since one review can cost far more than another in the same time.

Claude Managed Agents (beta, header `managed-agents-2026-04-01`) offers a ceiling measured in money: the optional `budget` field, passed at session creation. The platform keeps pricing what the session consumes at public list rates, a total called list cost, and issues no new model requests once that total reaches the budget. In Python, with an existing `agent` and `environment`:

```python
session = client.beta.sessions.create(
    agent=agent.id,
    environment_id=environment.id,
    budget={
        "type": "limit",
        "max_list_cost": {"amount": "800", "currency": "USD"},
    },
)
```

The amount is in cents, so this cap is $8. A request already in flight when the cap is crossed still finishes, which means the final list cost can end up a fraction past $8.